In the tres-cost-basis skill of the TRES Finance plugin for Claude Code, fixing missing fiat values is a two-part flow. Historical prices are looked up first and applied second. The lookup step uses the TRES MCP pricing queries, reached through the TRES Finance MCP connector. Behind them is the platform's pricing engine, which aggregates from CoinGecko, CoinMarketCap, exchanges and other sources.